**What comes before and after the brief**

A paralegal supporting an acquisition is mapping the team's workflow. She wants to know where the issues in a status report originate, and where an open decision goes once it becomes something that must be satisfied before the deal closes.

The deal-team-summary skill, in the corporate-legal plugin of Anthropic's anthropics/claude-for-legal repository, has two handoffs with other skills.

The first is inbound. The skill reads the accumulated findings from diligence-issue-extraction, so the brief summarizes issues that have already been extracted.

The second is outbound, to closing-checklist. Any "decision needed" item that resolves into a closing condition goes on the checklist. The handoff is limited to those items, so it doesn't cover every entry in the brief's "Decisions needed" section.

Her map is therefore a chain of three skills: diligence-issue-extraction, then deal-team-summary, then closing-checklist.